**If I turn on `allowAllClaudeAiMcps` in Claude Code managed settings, I assume "all" means every claude.ai connector loads everywhere and our MCP allow and deny lists get bypassed. Correct?**

Not correct, on both counts. Setting `allowAllClaudeAiMcps` to `true` loads the claude.ai connectors that Claude Code fetches itself alongside a deployed `managed-mcp.json`, but two limits remain.

First, your lists stay in force: `allowedMcpServers` and `deniedMcpServers` still apply to the connectors this key loads. Second, it doesn't reach every environment. When a cloud session's host carries a `managed-mcp.json`, as a self-hosted runner might, the connectors delivered to that session stay suppressed even with the key on.